**A gRPC-only collector and Claude Code gateway telemetry**

A collector that accepts OpenTelemetry Protocol (OTLP) data only over gRPC can't be fed by the Claude apps gateway, because the gateway speaks OTLP over HTTP only. Encoding is more flexible: protobuf works and so does JSON. Every export carries an identity stamp, which ties Claude Code usage to a developer. The feature that sends these exports on to the configured destinations is the gateway's OTLP/HTTP telemetry fan-out.